Users of a trip-planning assistant stare at a spinner while Claude works on an itinerary. To fill the silence, the developer rotates canned lines such as "Comparing routes," which have no link to what the model is doing.

Two parts of thinking on Claude Platform bear on this. First, thinking has display options, and these come with their own beta headers and their own behavior when a response is streamed. Second, certain models write progress updates, which is a per-model matter and should not be assumed for every Claude model.

The developer needs three details before changing the interface: the display option to use, the beta header that goes with it, and how it behaves in a stream. These, plus the models that write progress updates, are covered at:

```
https://platform.claude.com/docs/en/build-with-claude/thinking.md
```